**A long one-liner and chatty output**

Sun-hee, a site reliability engineer, wants Claude Code to obtain a registry token before downloading a plugin archive. Her draft is a 700-character shell pipeline, indented with spaces, that prints a "fetching token" message before the result.

That draft breaks the rules for a `headersHelper` command, whether it is set on a marketplace's `url` source or on a plugin entry (Claude Code v2.1.238 or later). The command text is limited to 500 characters of printable ASCII and cannot contain four or more spaces in a row. On stdout it has to print one JSON object that maps header names to string values, and it has to exit with code 0 within 10 seconds.

Sun-hee moves the logic into a script, sets `headersHelper` to `/opt/bin/mint-registry-token.sh`, and drops the status message so that stdout holds only:

```json
{"Authorization": "Bearer eyJhbGciOiJSUzI1NiJ9"}
```